**Does `tools` go inside `experimental` too?**

*I assumed every capability for my two-way Claude Code channel belongs under `experimental`, so I nested `tools` there. Is that right?*

No. Only the two channel capabilities live under `experimental`; `tools` is a sibling of it, directly under `capabilities`. For a two-way channel (an MCP server that pushes events into a session and exposes a reply tool) with permission relay, the TypeScript constructor from `@modelcontextprotocol/sdk` looks like this:

```ts
import { Server } from '@modelcontextprotocol/sdk/server/index.js'

const mcp = new Server(
  { name: 'webhook', version: '0.0.1' },
  {
    capabilities: {
      experimental: {
        'claude/channel': {},
        'claude/channel/permission': {},
      },
      tools: {},
    },
  },
)
```

`claude/channel/permission` is the opt-in for forwarding approval prompts remotely, which suits channels with a trusted sender path. Channels are a research preview feature; on Team and Enterprise, the organization has to enable them explicitly.